**Briefing: The Three Impact Trends in Anthropic's 2026 Agentic Coding Trends Report**

Under the heading "Impact trends: What agents may change in 2026," Anthropic's 2026 Agentic Coding Trends Report sets out three forecasts, numbered 6 through 8. All three concern agentic coding, the use of AI agents to carry out coding work, and each is stated as an expectation for 2026.

**Trend 6: Productivity gains reshape software development economics.** The forecast is conditional. Organizations that intelligently integrate agents into their software development lifecycle will see timeline compression, meaning shorter development schedules. According to the report, that compression affects two things: which projects are viable, and how quickly a company can respond to market opportunities.

**Trend 7: Non-technical use cases expand across organizations.** Anthropic anticipates steady growth in agentic coding among functional and business-process teams, and it counts this among the most significant trends of 2026. These teams are expected to create their own solutions to problems they experience and to improve the processes they use every day.

**Trend 8: Agentic coding improves security defenses—but also offensive uses.** The report describes security as being transformed in two directions at once. Building security into products becomes easier as models become more powerful and better aligned. The capabilities that help defenders, however, are also capable of helping attackers scale their efforts.

Taken in order, the three trends address the cost and pace of building software, the range of people who build it, and the contest between those who defend it and those who attack it.